**Q: `timeout` vs `read_timeout` on Guzzle when streaming from Claude in PHP. Aren't they redundant?**

They cover different waits. For `createStream()` in the Claude API PHP SDK, `'timeout'` limits how long you wait for the response to begin and nothing after that. `'read_timeout'` limits a stall in the middle of the stream, once output has started. To bound both on one request, set them together in `requestOptions:`:

```php
use GuzzleHttp\Client as GuzzleClient;

$options = [
    'streamingTransporter' => new GuzzleClient([
        'timeout' => 5.0,
        'read_timeout' => 10.0,
        'stream' => true,
    ]),
];
```

Keep `'stream' => true`, since without it the timeout covers the whole stream. Plan your error handling around the origin of the failure as well: a `'read_timeout'` error is raised by the HTTP client, not by the SDK.